Customer-managed encryption keys (CMEK) cover only one of the two parts of a Security posture attestation in claude.ai, which records an organization's standing on a security control. The comment, meaning the written answer saved with the attestation, is stored encrypted with the organization's key. Anthropic also stores the fields, such as the control, the value and the attesting account, but does not encrypt them with that key.